A developer at an event-planning company wants Claude to turn venue notes into slide decks, budget spreadsheets and printable handouts. He has begun gluing together separate file-generation libraries, guessing that ready-made help is missing now that the company accesses Claude through AWS.

Agent Skills are available on Claude Platform on AWS, the Anthropic-operated offering with AWS authentication and billing. All of the pre-built Skills, covering PowerPoint, Excel, Word and PDF, work there without extra setup, and they match the formats he needs. A request selects Skills through the `container.skills` parameter, the same one used on the first-party Claude API. Custom Skills go through `container.skills` as well, so if the company later creates its own Skill for house proposal layouts, the request uses the same parameter as for the pre-built ones.